**Q: I assumed a regulated healthcare company like League would need at least a year to get Claude Enterprise out to everybody. Was that the case?**

No, it took far less time than that. Anthropic's customer Q&A with League reports that the 12-year-old regulated healthcare company went company-wide on Claude Enterprise in under a quarter. Adoption of Claude reached 98%, up from 80% when League's company-wide rollout began. The 80% starting figure means that adoption was already high at the outset of the rollout. League builds software for health plans and providers, an industry in which, as Anthropic describes it, new tools typically wait weeks to get off the ground.